**Runbook: restarting an unattended Ruby job attached to a Managed Agents session**

Use this procedure when an overnight process that follows a Claude Managed Agents session through the Ruby SDK (`client.beta.sessions`) restarts while the session is mid-run and no person is available to approve tool calls.

1. **Open the stream before anything else.** It buffers live events while the history loads.
2. **Record past event IDs** in a `Set`.
3. **Look through the history for stranded calls.** A tool call whose permission is `ask` is paused for your decision. If it has no confirmation and no result, it still needs a `user.tool_confirmation`, even though the live loop will skip its ID.
4. **Tail the stream**, dropping duplicates.

```ruby
require "set"

stream = client.beta.sessions.events.stream_events(session.id)
seen_event_ids = Set.new
client.beta.sessions.events.list(session.id).auto_paging_each { |past| seen_event_ids << past.id }
# Step 3 belongs here: answer any unconfirmed ask found in the history

stream.each do |event|
  next if seen_event_ids.include?(event.id)
  seen_event_ids << event.id
  case event.type
  in :"agent.tool_use" | :"agent.mcp_tool_use"
    if event.evaluated_permission == :ask
      client.beta.sessions.events.send_(
        session.id,
        events: [{type: "user.tool_confirmation", tool_use_id: event.id, result: "deny"}]
      )
    end
  in :"session.status_idle"
    break unless event.stop_reason.type == :requires_action
  in :"session.status_terminated"
    break
  else
    # ignore other event types
  end
end
```

**Why the answer is `"deny"`.** `result` takes `"allow"` or `"deny"`, and `tool_use_id` is the `id` of the tool-use event. Approval logic is yours to write, and an unattended run should deny. Answering `"allow"` to every paused call is never acceptable.

**When the job exits.** An idle event with the stop reason `:requires_action` means the session is waiting on this process, so the loop continues and each paused call is answered at its own event. An idle event with any other stop reason ends the job.